**How to take a CIM from inputs to distribution with cim-builder**

The cim-builder skill, in the Investment Banking plugin of Anthropic's anthropics/financial-services repository, drafts a Confidential Information Memorandum (CIM) for a sell-side M&A process. Its workflow has four steps.

1. **Gather source materials.** The skill tells Claude to ask which of these inputs are available:
   - management presentations
   - historical financials covering 3-5 years
   - the budget or forecast
   - the company website and marketing materials
   - customer data, anonymized if needed
   - the org chart
   - prior presentations or board decks
   - a quality of earnings report, if one is available
2. **Apply the CIM structure.** The material is arranged under the skill's standard table of contents.
3. **Draft to the guidelines.** One guideline concerns confidentiality. The CIM includes a disclaimer page, and sensitive customer data is anonymized unless the seller approves otherwise.
4. **Produce the output.** The deliverables are a professionally formatted Word file (.docx), with charts and exhibits embedded in it, and a separate appendix in Excel that holds the detailed financials.

Two further instructions bring other people into the process. The skill says to work with legal on the confidentiality disclaimer and on any regulatory disclosures. It also says that management should review the CIM for factual accuracy, and that this review comes before distribution.